**Q: Someone on my team mentioned "Video Creation Skills" for Claude. What is that, exactly?**

Video Creation Skills is a plugin listed in the Claude plugin marketplace on claude.com. Its purpose is to have Claude make videos that are branded and narrated, and that carry word-synced captions, meaning the on-screen text is timed to the spoken words. According to the listing, the plugin covers several kinds of video, among them concept explainers, product demos and tutorials. It builds a brand kit for the user first, and the finished videos are exported as MP4 files.